Two versions of the same agent show an identical creation date on Mei's operations dashboard, and she suspects a bug. What she wants to display is when each revision was written.

The matching dates are correct. In the `anthropic_beta_bedrock_agent` data source, the public beta Anthropic Terraform provider's lookup for a Managed Agents agent on Amazon Bedrock, `created_at` records when version 1 was created, and it is the same on every version. The timestamp that Mei wants is `updated_at`, which says when the retrieved version was written. A third String attribute, `archived_at`, gives the time the agent was archived and is null if the agent is not archived.

```hcl
data "anthropic_beta_bedrock_agent" "shown" {
  agent_id = var.agent_id
  version  = 3
}

output "written" {
  value = data.anthropic_beta_bedrock_agent.shown.updated_at
}
```

This output reports when version 3 was written.